When a TypeScript project that caches Claude prompts starts failing after an SDK upgrade, or when it was built from an outdated code example, check whether the request still goes through the beta prefix. No prefix is needed, because `client.messages` supports prompt caching directly. The correct form is:

```typescript
client.messages.create(/* ... */);
```

The form that should be removed is:

```typescript
client.beta.promptCaching.messages.create(/* ... */);
```

In the Anthropic TypeScript SDK, the error typically tied to the old form is `TypeError: Cannot read properties of undefined (reading 'messages')`.